A product manager at a language-learning app types "weekly active users" into an AI analytics tool and wonders what the agent looks at to decide which data that phrase means.

In Anthropic's agentic self-service analytics stack, described by its data team on June 3, 2026 in "How Anthropic enables self-service data analytics with Claude," that job belongs to "sources of truth." These are the reference surfaces the agent consults to navigate the data warehouse, and they turn a stakeholder's phrase into a specific, governed entity in the data model. The team lists four, roughly in descending order of trust: the semantic layer (compiled metric and dimension definitions), lineage and the transformation graph, the query corpus (historical SQL), and business context. Together they reduce ambiguity between concepts and data entities.